**How to switch Claude Code sessions without leaving the terminal**

These steps move a Claude Code session that you started in the current terminal to the background and open agent view, the research-preview screen that lists background sessions as rows.

1. **Empty the prompt and press `←`.** The session moves to the background, and agent view opens with that session's row selected.

2. **Let a running tool finish, or skip the wait.** When a tool is running, Claude Code gives it up to about ten seconds, then moves the session, and Claude continues the response in the background. The wait is longer while a foreground subagent is running or a permission prompt needs your answer. A second `←` moves the session immediately, but foreground subagents that are still running restart from the beginning.

3. **Handle a cancellation.** If `Backgrounding cancelled` appears, follow the instruction in the message and press `←` again.

4. **Pick your next step in agent view.**
   * To open a session, select its row and press `Enter`.
   * To undo the switch and go back to the conversation, press `Esc`. If `Still starting` shows, wait a moment and press `Esc` again.
   * To exit to your shell, press `Ctrl+C` twice.

5. **Resend anything caught in the move.** Text you submit just as the session moves, whether a prompt or a `!` shell command, stops or isn't sent, and so does a prompt still waiting on hooks. Open the session, press `↑` at its prompt to bring the text back, and send it again.

To disable this shortcut, turn off the `leftArrowOpensAgents` setting in `/config`.